**The extra approval step while testing Linked billing**

Testing Claude Platform's Linked billing beta with a test customer, a second Claude organization of your own, involves one more task for the approver than choosing an organization and approving. The requirement lasts until your app goes live, and it falls on whoever approves the link, such as a test user with the Admin or Billing role in that organization. That person has to set a spend cap for your app.